The MCP TypeScript SDK's v1-to-v2 codemod, `@modelcontextprotocol/codemod`, rewrites four things in a v1 server: imports, `package.json`, registration calls, and handler context access. According to the SDK v2 guide in the mcp-builder skill (anthropics/skills), the developer should afterward confirm that `zod` ends up at `^4.2.0` or later, and then run the project's formatter and tests. For the complete migration instructions, the guide points to `https://ts.sdk.modelcontextprotocol.io/v2/migration/upgrade-to-v2.md`.